Diego teaches guitar and has a chord-practice tool that Claude built for him in a chat. A friend told him to click "Share," but on his Pro plan the artifact shows a "Publish" button, and he suspects something is broken.

Nothing is. His tool is a legacy artifact, the kind made in a chat, and legacy artifacts use different controls from other Claude artifacts. On Free, Pro, Max, and Ultra plans they show "Publish." On Team and Enterprise plans they show "Share & copy link." Diego clicks "Publish," copies the public link, and sends it to his students. A user on a Team or Enterprise plan would click "Share," then "Share & copy link," which produces a link that people outside the organization can't open.